A deny-batch-inference IAM policy for Claude Platform on AWS permits real-time inference and blocks batch processing. It has four statements: workspace-scoped allows, allows on `"*"`, a conditional grant of `sts:GetWebIdentityToken` for gateway calls, and a deny on three batch actions. It assumes SigV4 authentication.

```json
{
  "Version": "2012-10-17",
  "Statement": [
    {
      "Effect": "Allow",
      "Action": [
        "aws-external-anthropic:CreateInference",
        "aws-external-anthropic:CountTokens",
        "aws-external-anthropic:GetModel",
        "aws-external-anthropic:ListModels",
        "aws-external-anthropic:GetWorkspace"
      ],
      "Resource": "arn:aws:aws-external-anthropic:*:*:workspace/*"
    },
    {
      "Effect": "Allow",
      "Action": ["aws-external-anthropic:ListWorkspaces", "sts:TagGetWebIdentityToken"],
      "Resource": "*"
    },
    {
      "Effect": "Allow",
      "Action": "sts:GetWebIdentityToken",
      "Resource": "*",
      "Condition": {
        "ForAnyValue:StringEquals": {
          "sts:IdentityTokenAudience": [
            "https://api.anthropic.com",
            "https://platform.claude.com"
          ]
        },
        "StringEquals": {
          "aws:CalledViaLast": "aws-external-anthropic.amazonaws.com"
        }
      }
    },
    {
      "Effect": "Deny",
      "Action": [
        "aws-external-anthropic:CreateBatchInference",
        "aws-external-anthropic:GetBatchInference",
        "aws-external-anthropic:ListBatchInferences"
      ],
      "Resource": "*"
    }
  ]
}
```